Over several months, three engineers at a podcast-hosting company appended their own snippets to the `values.yaml` for the Claude Enterprise MCP tunnel stack's Helm chart. One engineer's setting never seems to matter, and no error has appeared. Another wants to know which options the chart offers at all.

The silent loss comes from a repeated key. When the same key appears twice in `values.yaml`, Helm keeps the last block only and prints no warning. Two separate `gateway:` blocks should become one:

```yaml
gateway:
  drainSeconds: 120
  config:
    log_level: debug
```

For the list of options, run `helm show values` followed by the chart address used at install time:

```bash
helm show values <chart-address>
```

That command shows all values of the MCP tunnel chart. After cleaning up the file for a running install, apply the change.